**A teammate wants to bump spending limits across our sessions next week. One of them hit its budget partway through a bad turn. Could the bump wake it? We use self-hosted Claude Managed Agents, and the agent is already unpaused.**

It could. A session sitting at its budget can continue its turn once someone raises the budget or removes it.

You don't need to pause the agent again to rule that out, because archiving the session prevents the continuation. Copy the session's files first and archive second. Archiving can't be reversed, and the session can lose `/workspace` as a result, so anything left uncopied is at risk. Do this before your teammate changes the limits.